**Q: Our competitive positioning section came back Low. I'm assuming that means we should have people look it over before relying on it, right?**

Yes. The Brand Voice plugin, built by Tribe AI for Claude Cowork, treats a Low confidence section of generated brand guidelines as a best-effort recommendation, and it strongly recommends team review. A section is rated Low when at least 2 of these apply: it rests on a single source only, it is primarily inferred from indirect evidence, it required significant interpretation, its sources conflict without resolution, or it has limited specificity. The plugin's example for this level is competitive positioning derived from one sales call where a competitor was discussed, with no supporting documentation.